**Code execution tool versions that satisfy Agent Skills**

The code execution tool comes in several versions on the Claude API, each selected by its `type` in the `tools` array. Agent Skills require the tool but are not bound to a particular version: any current one meets the requirement. `code_execution_20260521` works, as in this Python SDK argument, and so does `code_execution_20250825`:

```python
tools=[{"type": "code_execution_20260521", "name": "code_execution"}]
```

When picking a different version, take its `type` string from the listing on the code execution tool page of the Claude Platform docs.